Under **Requires review**, one of the **Publishing** settings an Owner can pick for a Claude Team or Enterprise organization, the plugin version a member submits is frozen. The review request contains that version only. Any edits the member makes to the plugin after selecting **Publish to org** are left out of the request that the Owner approves or denies.